Conversations with Claude, uploaded files and usage patterns from a member's account on a Team or Enterprise plan may be accessible to the person who manages that account for the organization. On these Claude for Work plans, that designated person, the Primary Owner, can request access to a member's user data. The request goes through data exports, which may include those three kinds of information.